Zero data retention is one of two data handling statuses listed for Claude's PDF support, the other being HIPAA. The feature's status is eligible, and the applicable endpoint is `/v1/messages`, the Messages API endpoint. The eligibility has a qualification: restrictions apply to Covered Models. PDF support being available on every Claude model therefore does not mean the zero data retention terms are unrestricted on every model.